Indirect prompt injection is a risk that comes with images from Model Context Protocol (MCP) tools in the MCP connector (beta) of the Claude Messages API. A returned picture may hold text written to steer Claude. When the `mcp-client-2026-11-21` header is on, the model, for example `claude-opus-5-6`, receives that picture first, and the developer's code sees it only afterward. The safeguard lies in choosing servers: connect only the ones you trust.